To see the Claude Managed Agents self-hosted sandboxes examples as they stood before their move to anthropics/claude-quickstarts, a developer can look in the history of anthropics/claude-cookbooks. The final copy kept there is in the `managed_agents/self_hosted_sandboxes` directory. The commit to open has the full hash `a4b0d89061bc65769fea7947c080b3b11d938515`, shortened to `a4b0d89`.